A consumer protection clinic has never kept one master list of open matters, and its director has not yet decided who will inherit several of them. She worries that an automated write-up will miss cases or make up assignments.

Step 1 of the `/semester-handoff` workflow in Anthropic's legal-clinic plugin (anthropics/claude-for-legal) addresses both concerns. It pulls active cases from intake records, the case_ids in `deadlines.yaml` and the client-comms folders. For each case it establishes which student currently owns it and whether that student is staying or leaving, then maps the outgoing owner to an incoming one. Where the successor is unknown, the entry reads "TBD — professor to assign". If a clinic maintains no central active-case list, the skill instructs Claude to request one: "Ask for it. Don't guess." She should expect to supply that list herself.